**Q: My own camera is working in my Android Zoom Video SDK app. When am I supposed to draw the other people in the session?**

Let events trigger it. The Zoom plugin for Claude, a partner-built plugin in Anthropic's `knowledge-work-plugins` repository, covers this in step 5 of its Android Lifecycle Workflow: "Render remote users when events indicate media state changes." Remote users are the other participants in the session, and the app renders them in response to events reporting that media state has changed. This step follows the one in which the app starts its local camera and microphone after a successful join. In the page's flowchart, the matching stage is "Handle remote user/media events", between "Start local media" and "Leave session".